The compaction request is the configuration source for the summarization step in on-demand compaction, a beta on the Claude API (header `compact-2026-09-04`) that returns a conversation summary in place of a reply. Whatever model, system prompt, tools and thinking settings appear on that request are the ones the summarizing call uses. A request sent with `model="claude-opus-5-6"` is therefore summarized by Claude Opus 5.6. The tools are read as definitions only and are not run.